**Q: We're pointing Enterprise Frontier Safeguards at our own bucket. I assumed Anthropic's systems would only write to it. Do they read from it too?**

They do both. Enterprise Frontier Safeguards (EFS) on Claude Platform lets you bring your own storage and do your own review. With that customer-owned storage, Anthropic's systems write your Sealed Safety Data to your bucket, then read it back in order to run automated safety monitoring.

That monitoring checks prompts and responses for misuse in every EFS workspace. It is fully automated, so no person sees your content during the check. If your bucket is in Amazon S3, AWS CloudTrail is the place to look at Anthropic's calls.